Finding out where the cursor currently sits is one of the jobs of the computer toolset in the Claude Messages API. The location is an (x, y) coordinate measured in pixels. The action that gets this coordinate is called `cursor_position`, its tool use blocks have `toolset_name` set to `"computer"`, and its input has the type `ComputerCursorPositionInput`.